**Q: I'd love comparable past deals on our target profile, but I worry about made-up numbers. How does the S&P Global Corp Dev tear sheet handle that?**

Precedent transactions appear in the Corporate Development (Corp Dev) tear sheet of S&P Global's tear-sheet skill when the M&A tools return recent deals involving the company's peers or the same sub-sector. The table's columns are Date, Target, Acquirer, EV ($M), EV/Rev and EV/EBITDA, where EV is enterprise value. The framing is contextual: "Recent transactions in [sub-sector] have valued targets at X–Yx revenue." If the tools have no such data, the skill tells Claude to note "Precedent transaction data not available from data source" rather than omit it silently, and not to fabricate precedent multiples.